Two doubts hold back Arman, an agricultural consultant who lives far from any well-known technology hub. He suspects that Anthropic only supports local organizers in a few big cities, and he has heard that someone in his own city may already be running Claude meetups.

Neither doubt rules him out of the Claude Community Ambassadors program, which supports people who lead the Claude community where they live. The program is global, and Ambassadors can be from any background and from anywhere in the world. Anthropic says it actively prioritizes geographic diversity. An existing organizer nearby is no obstacle either, since multiple Ambassadors can operate in the same city and Anthropic says they are welcome. Arman can apply from where he is, whether or not his city already has an Ambassador.